Matching timestamps by hand is how a warehouse team currently links Claude's tool calls to the work done in its stock-lookup MCP server. Under load, the matches are guesses.

Trace context from the Claude API's OpenTelemetry support removes the guessing. In requests to an MCP server, such as `tools/call`, the API places a W3C `traceparent` in `params._meta`. The server reads that value and uses it as the parent for its own spans, which then sit under the API's spans in the trace. For `tools/call`, the `traceparent` refers to the MCP client span. Servers connected through the Messages API's MCP connector and servers connected through the Managed Agents MCP connector both get it. The value is sent when the API request carries a `traceparent` header or when a destination, an endpoint configured to receive API spans, gets that request's spans.